Every request from a woodworking-plans app ends with the same pasted sentence: "The customer owns hand tools only." The developer appends it to whatever the customer types, afraid that the agent will otherwise suggest a table saw three replies later.

In Claude Managed Agents (beta), that sentence belongs in a `system.message` event, provided the agent's model supports the event. Its content is privileged, system-level context. The context takes effect for the turn it accompanies and applies to all subsequent turns of the session, so one send covers the rest of the conversation. With the Python SDK:

```python
client.beta.sessions.events.send(
    session.id,
    events=[
        {
            "type": "system.message",
            "content": [
                {"type": "text", "text": "The customer owns hand tools only."},
            ],
        },
    ],
)
```

After this event, the app can send plain `user.message` events containing only the customer's words. Because the note persists across later turns, write it as a standing condition rather than a remark for one reply.